Checking every Claude Tag Bundle's repositories, plugins, credentials, and domains against the values your scripts or Terraform applied through the Claude Tag API (beta, Claude Enterprise only) detects some manual expansions of what Claude can reach. Bundles are what grant that access. The comparison matters even under Claude Tag read-only mode, since that setting permits certain Bundle changes and people can therefore still broaden Claude's access.